# Troubleshooting: previews, widgets, drawings, or videos don't load in Claude Desktop on 3P

When visual content fails to load in Claude Desktop on third-party (3P), check whether the perimeter firewall (the corporate control over what the device can reach) blocks one of the hosts below.

**Artifact previews.** While `disableNonessentialServices` is `false`, the preview iframe comes from `www.claudeusercontent.com`, and its asset CDNs are `cdnjs.cloudflare.com`, `fonts.googleapis.com`, and `cdn.jsdelivr.net`.

**Connector and site icons.** Under the same setting, icons need `www.google.com` and `*.gstatic.com`. Linux devices also fetch the spellcheck dictionary through `redirector.gvt1.com`, which redirects to hosts under `*.gvt1.com`.

**MCP App widgets.** Every MCP Apps widget runs in a sandboxed iframe on a generated subdomain of its own under `claudemcpcontent.com`. A rule for one fixed subdomain doesn't cover the other widgets, so allow the wildcard `*.claudemcpcontent.com` while `disableNonessentialServices` is `false`. Add `assets.claude.ai`, which serves the fonts that those iframes load.

**Drawings.** In Claude Desktop 20.3155.0 or later, Drawings load libraries, maps, and fonts from `cdnjs.cloudflare.com`, `cdn.jsdelivr.net`, `unpkg.com`, `esm.sh`, `fonts.googleapis.com`, and `fonts.gstatic.com`, where `allowedEgressHosts` allows these sites. That key is the agent egress allowlist, a boundary independent of the firewall, so check both places.

**Videos on slides.** Playback applies to Claude Desktop 20.3155.0 or later with `artifactsEnabled` set to `true`. Allow `www.youtube-nocookie.com`, `player.vimeo.com`, `www.loom.com`, and `drive.google.com`. If those four are open and a video still fails, look at the hosts that each site serves its videos from, which must be allowed too. The sites pick those hosts themselves, and Anthropic has no list of them.